After a model upgrade, an oral-history project notices that its "space remaining" meter is too optimistic. The meter converts words to tokens with a ratio written back when the app ran on Claude Opus 4.6, and the app now uses Claude Opus 4.8.

The cause is the tokenizer, which determines how text is counted in tokens. Models before Claude Opus 4.7 fit about 750k words in 1M tokens. The current tokenizer, introduced with Claude Opus 4.7, fits roughly 555k words in the same 1M tokens. A 650k-word interview collection therefore sits under the older estimate and over the newer one.

The meter should store its ratio per model and use 555k words per 1M tokens for Claude Opus 4.8. Another common figure, 200k tokens as roughly 150k words, works out to the same ratio as the older 750k estimate.